# Worked Example: A Per-File Marketplace with an Old Defect

Suppose a Claude plugin marketplace stores each entry in its own file, `.claude-plugin/plugins/<name>.json`, and validates PRs with the `validate-plugins` action from anthropics/claude-plugins-community:

```yaml
      - uses: anthropics/claude-plugins-community/.github/actions/validate-plugins@<PINNED-SHA>
        with:
          marketplace-path: .claude-plugin/marketplace.json
          entries-dir: .claude-plugin/plugins
          scope-errors-to-changed: "true"
```

The `entries-dir` line marks the repo as per-file and enables two policy rules, or invariants: I6 (filename matches the entry name) and I7 (no direct edit of the assembled `marketplace.json`).

A PR changes one in-repo plugin folder. On the base branch, a different entry already violates I6.

**The old I6 violation.** I6 is not in the default `warn-invariants` list, `"I1 I3 I5 I8"`, whose codes count as WARN instead of ERROR. Ordinarily it would be an error. Here `scope-errors-to-changed` is `true` (its default is `false`), so per-entry violations (I3–I6, I8–I11) on entries the PR left unchanged become warnings, and the preexisting defect cannot block this PR.

**The touched folder.** Step 40 runs `claude plugin validate` on it. Step 41 JSON-parses its `.mcp.json`, `.lsp.json` and `hooks/hooks.json`, because the runtime always probes those files and crashes on a malformed one.

**Variation 1.** The PR also edits `marketplace.json` by hand. That breaks I7, and the whole-marketplace invariants I1, I2 and I7 are excluded from the downgrade and always error.

**Variation 2.** The workflow adds `fail-on-warnings: "true"`. Warnings from steps 11, 20 and 40 now count as failures, which defeats the downgrade, so the old I6 violation blocks the PR again. This input defaults to `false`.